**Handling unnecessary refusals on Claude 4.6 and later models**

To avoid a needless refusal from Claude 4.6 and later models or Claude Mythos Preview, state the request clearly in the `user` message. Clear prompting there should be enough, because Claude's handling of appropriate refusals is much improved. Older integrations dealt with the problem by writing the first part of the assistant's reply for Claude to continue. That workaround is called prefill, and these models no longer support it in the final assistant turn.